**Besides opening the app, is there any way to reach Claude from the rest of my iPhone? I'm on iOS 17 if that matters.**

It does matter, because these features are available on iOS 18 and above. On a supported version, Claude for iOS connects to the system in four ways. The Claude widget puts chat, dictation and camera buttons on your Home Screen or Today View. The "Analyze Photo with Claude" control sends images to Claude from Control Center or the Lock Screen. The "Ask Claude" App Intent lets you send a question from places such as Siri or Spotlight search. Finally, that same intent can be used as an action inside the iOS Shortcuts app. You would need iOS 18 or later to use any of the four.